**A familiar limit is reached sooner than expected**

A limit can seem tighter although its number hasn't moved. A long-running script accumulates output and call results from start to finish against the same limits, and a turn that covers several messages accumulates usage over all of them. This is how counting works with async tools, in beta for Claude Managed Agents. Limit values stay as they were, with a single exception for the time allowed to a call that becomes an MCP Task.